**Printing each finished message from a web-and-desktop agent in Python**

To see Claude's completed messages while an agent operates a browser and a desktop, iterate over the streaming runner and call `get_final_message()` on every stream. The runner comes from `client.beta.messages.tool_runner` in the Claude Python SDK, where both toolset classes are in beta. You supply the driver classes `MyBrowser` and `MyDesktop`, their `backend` and `display`, the URL policy, and the approval callable `confirm`.

```python
with (
    MyBrowser(backend, url_policy=url_policy) as browser,
    MyDesktop(display, confirm=confirm) as desktop,
):
    runner = client.beta.messages.tool_runner(
        model="claude-opus-5-6",
        max_tokens=1024,
        tools=[browser, desktop],
        messages=[
            {
                "role": "user",
                "content": "Type the page title of example.com into the open editor.",
            }
        ],
        stream=True,
        run_tools_eagerly=True,
    )
    for stream in runner:
        print(stream.get_final_message())
```